**Q: I'm building a model picker in C# and would love to stop hardcoding details about each Claude model. Can the models endpoint tell me more than names?**

Yes, and version 12.54.0 of the Anthropic C# SDK (2026-10-07) extended what you can read from it in three ways. First, it added lifecycle stage fields to `/v1/models`, along with a lifecycle stage filter, so you can both read a model's stage and narrow the list by stage. Second, it added a `line` field to model objects. Third, it added web search and code execution support to model capabilities, the part of the model data that describes what a model supports.

All three came in the same release, so 12.54.0 is the minimum C# SDK version for a picker that relies on them.